The law-student `cold-start-interview` skill in Anthropic's claude-for-legal repository places a check on each side of writing the student's profile. Before writing, it tells Claude to re-read the captured answers and catch contradictions, drifted specifics and gaps worth naming now. After writing, it tells Claude to confirm with the user in these words: "Here's what I captured — anything wrong?"